**The Railway Connector for Claude: An Overview**

Railway is a platform on which users run apps and infrastructure, organized into workspaces, projects, services and deployments. The Railway connector, which is listed in the Claude marketplace, lets Claude work with a user's Railway workspaces directly. Its listing sums up the purpose in one line: "Deploy, manage, and debug your apps and infrastructure on Railway".

The connector's abilities fall into three groups. The first group consists of actions that change something. Claude can create a new project, deploy a service from one of the GitHub repositories that the user has connected, redeploy a service, and manage feature flags.

The second group is about looking at what exists and how it is running. Claude can list the user's projects, services and deployments, and it can check the live status of an environment. It can also pull three kinds of logs: build logs, deploy logs and HTTP logs. The listing presents these abilities as a way to debug production issues without leaving the conversation.

The third group covers operations that are complex and take several steps. For these the connector includes railway-agent, which the listing describes as "a conversational bridge to Railway's own infrastructure agent". That agent belongs to Railway, and Claude reaches it through the bridge. It can inspect services, diagnose failures and apply configuration changes on the user's behalf.

A single conversation can draw on all three groups. A user might have Claude deploy a service from a connected repository, check the environment's status afterward, and turn to railway-agent if a failure needs diagnosis.